A veteran trademark partner distrusts setup wizards, because her careful phrasing about when to send a warning letter usually comes back as a row of settings. The cold-start-interview skill in Anthropic's ip-legal plugin (claude-for-legal repository) treats its output differently. It describes the practice profile as a document about the user's practice that the user will read and edit, and says "it is not a config file." For that reason Claude is told to use her words where it can.

One more instruction applies before writing begins. Claude must re-read any documents she shared in Part 3 of the interview, the practice-documents step: the portfolio, templates, playbook and OSS (open-source) policy. The skill states, "Do not rely on memory from earlier in the conversation."